A developer who needs to write prompts for Claude Haiku 4.5 or for Claude 4.6 and later models, or to update prompts built for an earlier Claude generation, can find all of this in one reference. It explains per-model differences, gives migration advice for older prompts, and teaches techniques that span general principles, tool use, thinking, agentic systems, output and formatting, and tips for specific capabilities. Anthropic titles that reference "Prompting best practices".